During panel rehearsals, a podcast producer keeps asking which guests have their microphones off, and her engineer wants the bot to report it. In the Zoom plugin's Linux Video SDK session-join example (anthropics/knowledge-work-plugins repository), the answer sits in `onUserAudioStatusChanged`, the callback that receives an `IZoomVideoSDKAudioHelper*` and a list of users whose audio status changed. Mute state is read in two steps: `user->getAudioStatus()` returns an `IZoomVideoSDKAudioStatus*`, and after a null check, `isMuted()` gives the state.

```cpp
IZoomVideoSDKUser* user = userList->GetItem(i);
if (user) {
    IZoomVideoSDKAudioStatus* audioStatus = user->getAudioStatus();
    if (audioStatus) {
        printf("[EVENT] Audio status for %s: Muted=%s\n", 
              user->getUserName(), 
              audioStatus->isMuted() ? "Yes" : "No");
    }
}
```

This block runs inside a loop over `userList->GetCount()` entries, after an early return when `userList` is null. Each listed guest then produces one line with their name and Muted=Yes or Muted=No.